**I'm new to this and work on rare diseases. A colleague told me the Synapse.org plugin for Claude is only useful for cancer genomics. Is that right?**

No, your colleague has described only one part of what it covers. According to its listing in the Claude marketplace, the Synapse.org plugin lets you discover and explore scientific datasets from collaborative research projects by searching Synapse. The kinds of data named are genomics, imaging and clinical data. The disease areas named are cancer, neurodegenerative diseases and rare diseases, and the listing adds "and more," so those three are not the full range. Rare diseases, your own field, are mentioned explicitly, and the search extends to imaging and clinical data as well as genomics.